**`extraKnownMarketplaces` in Anthropic-hosted cloud sessions**

`extraKnownMarketplaces` is the Claude Code setting that declares which plugin marketplaces should exist. When a repository lists marketplaces under it, an Anthropic-hosted cloud session doesn't add them. Adding a repository's marketplaces depends on the workspace trust dialog, the prompt in which you accept a folder as trusted, and an Anthropic-hosted cloud session doesn't show that dialog.